To find out which paths a read-only Claude Tag Bundle credential matches, look in claude.ai. The Claude Tag API, in beta for Claude Enterprise organizations only, can read such a credential but doesn't expose its paths. Java code receives `Optional.empty()`, Go and Ruby code receive `nil`, Rust and Python code receive `None`, and raw JSON holds `null`. The field in question is `path_prefixes`, spelled `pathPrefixes` in Java and PHP and `PathPrefixes` in C# and Go.